Retrieved text with an origin and a heading has its own content block in the Claude API C# SDK. The origin, for instance `"https://docs.example.com/api"`, goes in `Source`, and the heading, for instance `"API Reference"`, goes in `Title`. The passages form a list under `Content`, and `Citations` enables citing. This block is `SearchResultBlockParam`, placed in the user message's content list beside the question.

```csharp
new UserMessageParam
{
    Content = new List<ContentBlockParam>
    {
        new SearchResultBlockParam
        {
            Source = "https://docs.example.com/api",
            Title = "API Reference",
            Content = [new() { Text = "Rate limit: 1000 requests per hour." }],
            Citations = new() { Enabled = true },
        },
        new TextBlockParam { Text = "How many requests can I make per hour?" },
    },
},
```